A sheet-music search agent saves files from publishers' sites. Its developer filters page text carefully, yet reuses each download's name as given and copies console output into reports without a check, reasoning that those come from the browser and not from a stranger.

With the browser toolset, in beta in the Claude Python and TypeScript SDKs, everything a webpage returns is untrusted input. That covers more than the visible content:

- page text
- screenshots
- console entries
- network entries
- tab titles
- download names

The file name and the console lines therefore need the same handling he already gives the body text. A related rule applies when a `confirm` callback shows a call to a person for approval: escape every character outside printable ASCII in the URL and the input, because both can carry text from the page.